One helper in a hiking-guide app was researching a trail that had just closed, so the developer sent a stop signal. The other six helpers froze as well, along with the lead agent assembling the guide.

The event had no target. In Claude Managed Agents (beta), a multiagent session gives each agent its own thread, and a `user.interrupt` lacking `session_thread_id` reaches every thread that isn't archived, the primary one included. Adding the field narrows the stop to a single thread. In the Python SDK:

```python
# halts all non-archived threads
client.beta.sessions.events.send(session.id, events=[{"type": "user.interrupt"}])

# halts only the closed-trail helper
client.beta.sessions.events.send(
    session.id,
    events=[{"type": "user.interrupt", "session_thread_id": trail_thread_id}],
)
```

If the agent has dynamic workflows on (runs that handle work with many pieces), open runs and their threads are governed by separate interrupt rules.